**A script's final value as a text result in browser use**

When code runs in a webpage's own context on Claude's behalf, the tool result is a piece of text holding the value of the script's closing expression. This capability is withheld by default, and the safe course is to keep it disabled unless a task truly requires it, because Claude acts on untrusted content from live pages. In the browser use tool, `browser_toolset_20260801`, the member is `javascript_exec`, and your application's executor runs the script in its own browser.